The owner of several industrial buildings leaves daily leasing to others but has to decide on deals herself. Her company uses Yardi Deal Manager, and she asks whether a Claude add-on for that system is meant only for the people who negotiate leases. The Claude marketplace listing for the Yardi Deal Manager plugin names a wider audience. It says the plugin is built for four groups: leasing teams, brokers, asset managers and property owners. What they share, in the listing's words, is that they "need timely, reliable insights to make confident decisions." As a property owner she is one of the named users, and so are her asset manager and her broker. The plugin connects Yardi Deal Manager data to Claude, where she can ask about deals, tenants, properties, vacancies and CRM records conversationally.